**Q: S&P Global Plugin: which skills are in it, and what do they need?**

There are three skills in the S&P Global Plugin from the anthropics/financial-services repository:

- **Tearsheets** produces a one-to-two page company document in Word format.
- **Industry Transaction Summaries** covers recent M&A and deal activity for a sector or a company.
- **Earnings Previews** gives a structured preview of an upcoming earnings report.

In the plugin's README, the entry for each of the three skills lists the same requirement, which is an S&P Global LLM-ready API subscription. All three draw on data from S&P Capital IQ.